**Q: Agent wrote `proposal.md` in my Managed Agents session. Can I get the text out of the event log?**

You can, when the agent produced the file with the `write` tool. In Claude Managed Agents (beta), that call is logged as an `agent.tool_use` event whose input holds both the path and the content. List the session's events with the Python SDK, match on the tool name and file path, and read `ev.input["content"]`:

```python
BETAS = ["managed-agents-2026-04-01"]

proposal = ""
for ev in client.beta.sessions.events.list(session.id, limit=1000, betas=BETAS):
    if (
        ev.type == "agent.tool_use"
        and ev.name == "write"
        and ev.input["file_path"].endswith("proposal.md")
    ):
        proposal = ev.input["content"]
        break
```

The loop stops at the first matching event, and `proposal` stays an empty string if none matches. Change the `endswith` argument to recover a different file.